A product manager doubts that rewording one sentence deserves a ticket. His engineer wants to revise the first line of their prompt to Claude before changing anything else, and he asks whether such an edit has ever moved a number.

It did in the meal-plan example of the Claude Academy course "Claude with Amazon Bedrock." The prompt began as "What should this person eat?" Its opening line was restructured to be clear and direct, meaning plainly worded and phrased as an instruction:

"Generate a one-day meal plan for an athlete that meets their dietary restrictions."

The evaluation score for output quality rose from 2.32 to 3.92, with the opening line as the only thing restructured. Those figures belong to that one example, but they support the engineer's plan to begin with the first line.